Choosing a report builder for a Claude app eval is settled by a file check. The Claude API skill has two scripts that read the same flow directory (the folder `.claude/hillclimb/<flow>/` holding per-variant results and traces) and produce the same `trajectory/scores.tsv`. The rule is to look in the extracted skill's `shared/evals/report/` folder, take the richer `build-report.mjs` if it is there, and fall back to `build-report-lite.mjs` if it is not.